A data lead is documenting warehouse tables for four departments in one package for Claude. A question about the sales pipeline shouldn't require Claude to load campaign or billing notes.

The skill-creator skill in Anthropic's financial-services repository covers this with "Domain-specific organization," its second pattern for progressive disclosure (loading a skill's content in stages). A skill with multiple domains splits its content by domain to avoid loading irrelevant context. In its `bigquery-skill/` example, SKILL.md holds overview and navigation, and a `reference/` folder holds finance.md (revenue, billing metrics), sales.md (opportunities, pipeline), product.md (API usage, features) and marketing.md (campaigns, attribution). When a user asks about sales metrics, Claude reads only sales.md.

The same idea applies to frameworks or variants. In the `cloud-deploy/` example, SKILL.md holds the workflow and provider selection, and `references/` holds aws.md, gcp.md and azure.md. When the user chooses AWS, only aws.md is read.